**Q: Once I approve a payment run and my connector supports sending money, the ap-processor skill sends the payments for me, right?**

No. The ap-processor skill in Anthropic's Small Business plugin only stages bills and proposes payments. Its Payment Run reference states in bold: "No payment is ever initiated here." The owner executes the payment in their own bank or ledger.

A capable connector, meaning a link to one of your business tools, does not change the rule. Even where a connector technically allows initiating a payment, the instruction is that the owner presses the button. The reference acknowledges the small cost in time and accepts it: "That boundary is worth more than the two minutes it saves."